When a clinic needs a record of a voicemail, call, text, email, letter or in-person exchange with a client, the Claude marketplace plugin Legal Clinic adds a dated entry to an append-only record for that case. The entry notes direction, medium, a summary and action items. The skill responsible is `client-comms-log`, which operates together with `/client-letter`, the plugin's skill for routine client correspondence.